`id-token: write` belongs in the `permissions` block of any GitHub Actions workflow that authenticates to the Claude API through Workload Identity Federation. It can be set for the whole workflow or for an individual job. The reason it is mandatory is that GitHub issues identity tokens only on explicit request, and Workload Identity Federation needs that token to exchange for an Anthropic access token. A typical block pairs it with read access to the repository contents:

```yaml
permissions:
  id-token: write
  contents: read
```